# Questions from Team and Enterprise admins about Claude's Plugins change

**Where do the Plugins & skills and Connectors areas of Organization settings go?**
They become one group named Plugins. The group holds separate pages for plugins, connectors, policy, marketplaces, and requests.

**Are plugins and connectors now governed by one set of controls?**
Largely not. Members see plugins, skills, and connectors together on one Plugins page, but on the admin side plugin controls and connector controls remain mostly separate, and most of the controls that admins already use stay in place.

**Does an admin have to prepare anything?**
That depends on the organization's Skills setting. With Skills enabled, nothing is required. With Skills disabled, keeping plugins in the Claude Desktop app means turning Skills on before November 30, 2026, which takes an owner and also requires Cloud code execution and file creation to be on.

**What happens if Skills simply stay off?**
That is the way to block plugins. Starting November 30, 2026, they stop working in Claude Cowork and the Code tab.

**Does the BAA extend to these features under the HIPAA configuration?**
No. For an organization that uses the HIPAA configuration, its BAA (business associate agreement) doesn't cover connectors, plugins, or skills. An owner's decision to turn them on doesn't change that, so protected health information (PHI) has to be kept out of them.